**I added a `send_to_user` tool, so I'm now guaranteed to see everything Claude says during async calls, right?**

No. With async tools on the Claude Messages API, two measures improve the odds that Claude's reply or report reaches your application: a tool that sends the user a message, and Anthropic's recommended text for answering a call to the `wait` tool. Neither is a guarantee. Claude remains able to write plain text and then call `wait`, and on some models text before a tool call arrives as a `thinking` block that is empty at the default `thinking.display`.

The model matters too. On Claude Fable 5, the recommended wait-answer text helps less than it does on the other models.